**Recording exceptions to the playbook for one engagement**

A client may need a 24-month liability cap where the house standard is 12, a relationship-preserving tone because the counterparty is a strategic partner, or English law rather than Delaware law. Each of these departs from the practice-level playbook for a single matter and for no other. Anthropic's employment-legal plugin, in the claude-for-legal repository, uses those three cases as sample entries for the place where such deviations are written down: the "Matter-specific overrides" heading of the matter-workspace skill's `matter.md` template, the file describing each client engagement.